A new associate at a wealth management firm compares two household reports that a senior colleague prepared and notices that one is missing parts the other has. He wonders whether something broke. Both reports follow `templates/drift-analysis.md` from the portfolio-rebalance-review skill in Anthropic's Claude for Financial Advisors plugin, and the gaps can be by design.

The template opens in a fixed order: Executive Summary, Data Note, Current Allocation, Drift vs. [Reference], Risk & Scenario Analysis and Further reads. The last three are omitted when they do not apply to the run. The drift part drops out when the run was only a risk or scenario question with no target to drift against. Risk & Scenario Analysis drops out when the analytics pass did not run. Further reads drops out when the advisor accepted no additional reads.